A marketplace clone in Claude Code can fail with `terminal prompts disabled`, `fatal: unable to get password from user`, or `fatal: Cannot prompt because user interactivity has been disabled`. Each one signals that git needed to ask for something and was not allowed to. The clone succeeds only with credentials available to git without prompting or calling an askpass helper. This follows from how Claude Code launches the clone: SSH is put in batch mode, and git's prompts and askpass programs are disabled, even a program configured through `GIT_ASKPASS`.